**Q: How can I see how much of my weekly allowance is left? We use Claude Desktop through a company gateway.**

Open Settings > Usage and look for the "Your usage limits" card, which Claude Desktop v4.23118.0 (2026-11-05) added for third-party deployments. It shows your session usage limits and your weekly usage limits. Two conditions apply: you sign in to a gateway in the app, and that gateway reports the limits. If the limits don't show, check those two points. Spend limits are a separate matter and do not show on that card.